**Q: We like to keep storage and keys apart from the project that makes model calls. Is that layout allowed when offering EFS for Claude on Google Cloud?**

Yes. With Enterprise Frontier Safeguards (EFS, in beta) on Claude models on Google Cloud (Google managed), the buckets and the encryption key can sit in the project that calls Claude or in a different one. Whichever layout you pick, link every project involved in the Verification Portal, including one that only holds buckets or a key.

Two cautions apply when choosing projects. Avoid any project that already serves production traffic, because its requests can be refused during setup. And if another of your Anthropic organizations uses a project, ask your Anthropic account team first.